Amazon Bedrock's `bedrock-runtime` endpoint supports streaming of Claude Messages API responses, with stable status and availability for all models. It differs in one respect from streaming on the Claude API, where setting `"stream": true` delivers the response as server-sent events (SSE). The `bedrock-runtime` endpoint does not stream plain server-sent events, so a client for it shouldn't assume a plain SSE stream.